**Finding MCP tool settings in a Managed Agents response**

To see how tools from a Model Context Protocol (MCP) server are configured on an agent, scan the `tools` array returned by the Claude API's beta `POST /v1/agents` endpoint (`managed-agents-2026-04-01`). Server-wide resolved defaults are in `default_config`, individual tools appear in `configs` with their `name`, `enabled` flag and `permission_policy`, and `mcp_server_name` gives the server's name. The object combining these is `BetaManagedAgentsMCPToolset`, recognizable by its `type`. A fragment without the two config fields:

```json
{ "type": "mcp_toolset", "mcp_server_name": "example-mcp" }
```